`$client->messages->batches->resultsStream($batch->id)` reads the results of a Message Batch in the Claude API PHP SDK, and no other method does that job. In particular, the shorter name `results()` is not defined. The method takes the batch ID, and its return value is iterated one result entry at a time.

```php
foreach ($client->messages->batches->resultsStream($batch->id) as $entry) {
    echo $entry->customID, "\n";
}
```

Call it after polling `retrieve()` has shown `processingStatus === 'ended'` for the batch.